**`claude_apps`: the tag namespace for chats and sessions**

`claude_apps` goes where `claude_project` normally sits in a tag group-by or filter of Claude Platform's Usage and Cost Analytics API (beta, header `analytics-usage-cost-2026-08-24`). With it, a report includes tags that members put on chats and sessions. A URL filter reads:

```
tags[claude_apps][cost_code][]=CC-4410
```

In the SDK or the `ant` CLI, the `tags` filter (cli: `--tags`; csharp, go: `Tags`) nests each key and its values under `claude_apps` (java, php: `claudeApps`; csharp, go: `ClaudeApps`). A filter's keys and values are part of the URL, so they can appear in request logs.